A higher price does not bring a later knowledge cutoff in this pair of Claude models. Claude Opus 5.6, at $4/$20 per million input/output tokens, has reliable knowledge through October 2026. The model at $8/$40, twice the price, has reliable knowledge through June 2026, and that model is Claude Fable 5.2. Default effort also differs, with `high` on Fable 5.2 and `medium` on Opus 5.6. Context (1M tokens), max output (128K), Moderate latency and always-on adaptive thinking are common to both.